**Project tags: delay and partial coverage**

Project tags, the labels that classify Claude Enterprise usage and cost by claude.ai project, come with two properties that any system built on them should allow for. One is delay: a change can take some hours to reach reports. The other is partial coverage. A project's tags count only for usage inside that project, and only in some Claude products, while some usage has no project at all. Both points hold for integrations that use the Admin API for project tags, which is in beta.